**Annotated Python types for a Claude Code Analytics API response**

Writing types is a quick way to learn the nesting of `/v1/organizations/usage_report/claude_code`, the Admin API endpoint that reports daily Claude Code usage on the Claude API. These `TypedDict` classes are your own code and model part of the JSON.

```python
from typing import Literal, Optional, TypedDict, Union

class UserActor(TypedDict):
    type: Literal["user_actor"]
    email_address: str

class ApiActor(TypedDict):
    type: Literal["api_actor"]
    api_key_name: str

class Lines(TypedDict):
    added: int
    removed: int

class CoreMetrics(TypedDict):
    num_sessions: int
    lines_of_code: Lines
    commits_by_claude_code: int
    pull_requests_by_claude_code: int

class Tokens(TypedDict):
    input: int
    output: int
    cache_read: int
    cache_creation: int

class ModelUsage(TypedDict):
    model: str
    tokens: Tokens
    estimated_cost: dict

class Record(TypedDict):   # other dimensions omitted
    actor: Union[UserActor, ApiActor]
    organization_id: str
    core_metrics: CoreMetrics
    tool_actions: dict
    model_breakdown: list[ModelUsage]

class Page(TypedDict):
    data: list[Record]
    has_more: bool
    next_page: Optional[str]
```

`Page` is the outer object. Records arrive in `data`, `has_more` flags another page, and `next_page` carries its cursor. The cursor is optional because a single-page result reads `"has_more": false, "next_page": null`.

The actor, meaning the user or API key behind the activity, needs a union. Branch on `type` before reading `email_address` or `api_key_name`. The organization's UUID sits beside the actor in `organization_id`.

Within `core_metrics`, `num_sessions` is the number of distinct sessions that the actor started, and `added` and `removed` sum lines over every file. A record might hold 5 sessions, 1543 lines added, 892 removed, 12 commits and 2 pull requests.

`tool_actions` has the keys `edit_tool`, `multi_edit_tool`, `write_tool` and `notebook_edit_tool`, for Edit, MultiEdit, Write and NotebookEdit. Each maps to `accepted` and `rejected` counts of proposals.

`model_breakdown` is a list with an entry per Claude model used, each joining the `model` identifier to four token counts and that model's `estimated_cost`.